Dmitri is setting up an agent that checks engineering calculations. He has been writing "try harder" in the prompt and would prefer a real setting for how much work Claude puts into each call.

Claude Managed Agents on Amazon Bedrock offers the optional `effort` setting on the beta Create Agent endpoint (`POST /anthropic/v1/agents`). It belongs in the object form of `model` and sets how hard Claude works on each inference call. It accepts a bare level string such as `"low"`, `"medium"` or `"high"`, or an object such as `{"type": "high"}`.

```json
"model": {"id": "us.anthropic.claude-sonnet-5-5", "effort": "high"}
```

Without `effort`, the model's default level applies, if the model has one. Should Dmitri later update the agent with the stored model ID and no `effort`, the stored level is kept, provided the model still accepts that level.